**Can retry-on-error catch an optional field that Claude dropped?**

*My wrapper retries failed Claude Sonnet 4.6 structured outputs calls, so I assumed incomplete JSON would get a second attempt.*

The retry won't fire, because nothing fails. On Claude 5.5 and earlier models, Sonnet 4.6 included, skipping an optional property in schema-constrained output still yields a successful request. Take this schema:

```json
{
  "type": "object",
  "properties": {
    "notes": { "type": "string" },
    "name": { "type": "string" },
    "email": { "type": "string" },
    "age": { "type": "integer" }
  },
  "required": ["name", "email"],
  "additionalProperties": false
}
```

Claude writes properties in listed order. Once it opens with `name`, the earlier `notes` is out of reach, even if the input has a value for it, and `{"name": "John Smith", "email": "john@example.com", "age": 35}` comes back as a success. Fix the schema instead: list `notes` after the required properties, or require it and allow `null`.